**How could a script confirm its own call?**

Self-confirmation becomes possible in Claude Managed Agents with async tools when a script that the agent started gets hold of the wrong secret. To prevent it, withhold two things from the agent outright: any Developer API key and any Claude API access token. On a self-hosted worker there is a further route, through the worker's AWS or Google Cloud credentials. Close it by executing tool calls out of reach of those credentials and of the cloud metadata server.